**One deployment per bucket when you replace S3 storage**

Anthropic needs continued access to your old Amazon S3 bucket while your data is still in it, so the deployment for a replacement bucket has to be separate from the original. Repointing the stack you already have breaks that access. In practice, separation means a second, dedicated CloudFormation stack for the new bucket, or a dedicated folder if you deploy with Terraform. The rule covers customer-owned storage for Enterprise Frontier Safeguards on Claude Platform, currently in beta.